# Timeline: the life of a floor layout in Claude for Manufacturing

A floor layout is the saved record behind the floor view, the plant schematic in the daily-production-report skill of Anthropic's Claude for Manufacturing plugin. It passes through these stages.

**First reading.** The user attaches a floor plan and Claude reads its labels. Read confidence is `poor` when more than a quarter of the machines have labels marked `unsure`, or when the text cannot be read at normal size. A plan in that state ends the attempt for now: the skill directs Claude to halt the setup turn and ask for a clearer drawing.

**Saving.** After the user approves the proposed layout, a second turn saves it. The floor view aims to avoid a layout that exists only in the task where it was set up, because every new thread would then start from nothing. When the plant setup page cannot be saved, the layout is kept in the current task's `profile_path` (where the plant profile is held), and Claude is instructed to tell the user that it lasts for this task only.

**A machine arrives later.** An asset that first shows up in the data after confirmation is not placed on the schematic. It is listed beneath it as new since the layout was confirmed, so an outdated layout cannot silently hide a machine added last month.

**The floor changes.** Nothing re-reads an altered drawing automatically. A changed floor needs a fresh setup turn, in which `Layout version`, the layout's version line, rises by 1 and the user confirms the layout once more.